Twenty items per page is the page size when a request for an organization's invites in the Claude API does not specify one. A caller who wants smaller or larger pages can choose any size from `1` up to `1000`, and `1000` is the ceiling for a single page. On `GET /v1/organizations/invites` (List Invites), the query parameter that carries this number is `limit`.